**A home-made cleanup loop and its gaps**

To stop her agent's history from ballooning, a freelance developer wrote a small Python helper that blanks out old tool output:

```python
def demo_clear_tool_results(messages: list[dict], keep: int = 3) -> int:
    positions: list[tuple[int, int]] = []
    for mi, msg in enumerate(messages):
        if msg.get("role") != "user" or not isinstance(msg.get("content"), list):
            continue
        for bi, block in enumerate(msg["content"]):
            if isinstance(block, dict) and block.get("type") == "tool_result":
                positions.append((mi, bi))
    to_clear = positions[:-keep] if keep > 0 else positions
    for mi, bi in to_clear:
        messages[mi]["content"][bi]["content"] = "[cleared to save context]"
    return len(to_clear)
```

This is tool-result clearing in minimal form: walk the messages, find `tool_result` blocks, and replace all but the most recent few with a placeholder. It lacks token counting and automatic triggering, correct `tool_use`/`tool_result` pairing invariants, tool-specific exclusions, and model-side awareness that clearing happened. The Claude API provides a robust, tested version as the `clear_tool_uses_20250919` context edit.